**Deployed to 30 people, usable by the whole tenant**

A finance controller assumes that AWS spending on Claude is capped to the 30 analysts chosen when the Office add-in was deployed. On the Bedrock direct path of Claude for M365, that assumption is wrong.

The users and groups picked for deployment decide only who receives the add-in manifest. The Bedrock role's trust policy accepts any ID token that Microsoft Entra ID issues in the tenant for the add-in's application ID, and Entra ID makes an application available to all tenant users by default. Any tenant user who has the role ARN, which is not a secret, can therefore invoke Claude models at the AWS account's expense.

The role created by `/claude-for-msft-365-install:setup` grants only `bedrock:InvokeModel` and `bedrock:InvokeModelWithResponseStream`, so the exposure is model spend, not data access. Requiring assignment on the Entra enterprise application limits it.